A customer success head at a help-desk vendor distrusts what rivals say about themselves. She wants outside views on how buyers feel, where the market places each company, and what story the press tells.

The `competitive-brief` skill in the Marketing plugin of Anthropic's `knowledge-work-plugins` repository answers with secondary sources, meaning material from third parties. Three of its categories line up with her three questions. Review sites, namely G2, Capterra, TrustRadius and Product Hunt, supply customer sentiment themes. Analyst reports from Gartner, Forrester and IDC show market positioning and category placement. News coverage in TechCrunch and industry publications covers funding, partnerships and narrative. The skill lists these alongside primary sources such as the competitor's own website and newsroom, so a brief draws on both the company's claims and independent accounts.